**Which check failed? A decision guide for the Zoom plugin's orchestration code**

The sample code in the Zoom plugin's guide "Meeting + Webhooks + OAuth Refresh Orchestration" can fail at several distinct points. The symptom shows where to look.

**If the error is `token_refresh_failed:<status>`,** it came from `TokenBroker.refresh()`, the method that obtains access tokens. It throws this when `https://zoom.us/oauth/token` answers its POST with a non-OK status. The request's inputs are the query parameters `grant_type=account_credentials` and `account_id`, plus a Basic authorization header made from base64 of `clientId:clientSecret`. On success the method would have saved `access_token` with an expiry of now plus `expires_in * 1000` ms.

**If the error is `create_meeting_failed:<status>`,** it came from `createMeeting(tokenBroker, userId, payload)`, which POSTs JSON with a Bearer token to `https://api.zoom.us/v2/users/${encodeURIComponent(userId)}/meetings`. Only a first response of 401 earns a retry, and there is just one. A final status of 401 therefore means that the single retry also failed. Before that retry the function calls `forceRefresh()`:

```ts
invalidate() {
  this.state.accessToken = '';
  this.state.expiresAt = 0;
}

async forceRefresh(): Promise<string> {
  this.invalidate();
  return this.getToken();
}
```

Emptying the token and zeroing the expiry keeps `getToken()` from serving the old cached value.

**If `verifyZoomSignature` returns false for an incoming webhook,** the computed value did not equal the `x-zm-signature` header. The expected value is `v0=` followed by the HMAC-SHA256 hex digest of `v0:{timestamp}:{rawBody}`, keyed with the webhook secret. The timestamp comes from `x-zm-request-timestamp`. Check which body was hashed, since the function uses `req.rawBody` when present and otherwise falls back to `JSON.stringify(req.body)`. The guide advises capturing the raw body in `express.json({ verify })`.